**My system prompt lives in a text file. Do I need to read it into a string myself before giving it to the Python Agent SDK?**

No. The SDK accepts a `SystemPromptFile` dict that loads a custom system prompt from disk in place of a string. It has exactly two fields, both required: `type`, which must be `"file"`, and `path`, which points to the file that contains the prompt. The SDK translates this form into the Claude Code CLI's `--system-prompt-file` flag.

```python
from claude_agent_sdk import ClaudeAgentOptions

options = ClaudeAgentOptions(
    system_prompt={"type": "file", "path": "prompts/system.txt"},
)
```

The file form is the one to choose for a large prompt, because a string `system_prompt` travels as a command-line argument and is subject to operating system length limits.